**Update Google-Managed Data Controls** is a Providers endpoint in the beta User Profiles API of the Claude API. It modifies a user profile's Google data controls in one of two ways: by turning a control on or off, or by changing the key or bucket that is set for a region. The update is partial, so controls and regions omitted from the request stay as they are. It is called with POST, and `{user_profile_id}` identifies the profile to change:

```
POST /v1/user_profiles/{user_profile_id}/providers/google/data_controls
```